Listing a user's cloud recordings and reading recording content are separate permissions in Zoom MCP. To read content, the app needs `cloud_recording:read:content`, which the `get_recording_resource` tool depends on. To list recordings, it needs `cloud_recording:read:list_user_recordings`, the scope behind the `recordings_list` tool. Both scopes fall under the Recording product area in the scope table of the Zoom plugin's OAuth setup guide.